Five properties should stay uniform across the bullets inside a single slide box or section: font size at a given level, the gap between bullet and text, bullet size, the indent of primary bullets, and the symbol itself. Only the symbol carries an exception, for cases where bullets are differentiated on purpose. This rule is titled "Bullet Consistency" in `formatting-standards.md`, the PowerPoint reference of the pitch-deck skill in Anthropic's Pitch Agent plugin.